A sales manager at a small software reseller spends her mornings flipping between a chat window with Claude and the browser tab that holds her customer records. She copies a deal's details over, asks a question, then goes back to change a field. Her team keeps those records in Salesflare, a CRM (customer relationship management system).

The Salesflare plugin, listed in the Claude marketplace, removes that back-and-forth. It connects Claude to her Salesflare CRM, which lets her find, summarize and update sales data without switching tools. To set it up, she opens the Salesflare listing at claude.com/marketplace/plugins/salesflare and selects "Add to Claude". The listing's tagline describes the purpose in one line: "Manage and explore your CRM in Claude".